The build image at a transit authority ships an SDK release that was frozen months ago, and it has no method for logging a Claude Enterprise (claude.ai) member out of all devices. Upgrading means a long review, and the on-call developer needs the capability tonight.

When the installed SDK or `ant` CLI version doesn't include the Admin API's beta sign-out endpoint, the request can go over plain HTTP. It has no body:

```
POST https://api.anthropic.com/v1/organizations/users/user_01AbCdEfGhIjKlMnOpQrSt/sign_out
anthropic-beta: admin-user-sign-out-2026-10-08
```

Authenticate with an Enterprise Admin API key that has the `write:members` scope, and include the `anthropic-version` header, which belongs on every request. The `anthropic-beta` line is mandatory. Without it the API answers 400, and the error message names the value that was expected.